**Visual check for UI work**

The visual check is how Claude Academy's AI-native SDLC playbook closes the feedback loop, Claude's self-verification cycle, for UI work. The engineer gives Claude a browser or screenshot tool along with the mock, then lets it iterate through four actions: implement, screenshot, compare, and adjust. Two or three rounds of this cycle is normal, and the result should improve with each one.